A podcast producer named Tomás has five voice samples of different lengths on his laptop and wants a generated promo clip to resemble them. He needs to know which files he can actually send.

Seedance 2.0 R2V (reference-to-video) accepts `audio_urls[]` as a reference for the voice character it generates, and the QuickDesign CLI exposes this as `--reference-audio`. According to the QuickDesign skill's voice-continuity reference, the flag is repeatable, but one call takes at most 3 audio references. Each file must be mp3 or wav, run 2-15 seconds, and be no larger than 15MB. Tomás therefore picks no more than three of his five samples, drops or trims any that run past 15 seconds, skips any shorter than 2 seconds, and repeats `--reference-audio` once for each file on the `quickdesign video generate` call.